Daniel, a computer science student, is building a club membership app for his final project. He knows how to write SQL queries from class, has no wish to run a database server, and has come across an unfamiliar product name while browsing add-ons for Claude. He wants to know what kind of thing it is.

The name is Aurora DSQL, and it appears in the listing of the Databases on AWS plugin in the Claude marketplace. That listing describes Aurora DSQL as a serverless, distributed SQL offering for developing applications. The description comes in the entry for dsql, the plugin's component for building with Aurora DSQL, which ends on developing applications "with a serverless, distributed SQL…" before the text is cut off. For Daniel, the listing's three terms line up with his question: Aurora DSQL is SQL, it is serverless, and it is distributed.